**The division of duties around an MCP tunnel in Claude Enterprise**

A request from Claude to a private MCP server crosses systems run by two parties. Anthropic sends the request through the tunnel to a proxy in the customer's network, and the proxy forwards it to the MCP server. Each party has defined duties.

Anthropic's share has three parts. It restricts tunnel access so that only Anthropic can send requests. Before any request goes to the proxy, it validates the proxy's server certificate against the organization's certificate authority (CA). And it delivers Claude's requests only to tunnels that the organization owns.

The organization carries responsibility for all content and traffic that transits the tunnel. Its credential duties are to secure the connect token, the setup token, and the TLS private keys with its own secrets-management controls, and to replace the connect token, server certificate, and CA in time.

Its server duties follow from a limit of the design: the proxy doesn't authenticate its caller, and the tunnel doesn't authenticate to MCP servers. The organization therefore requires OAuth on every MCP server, gives each server only the tools that its purpose calls for, and restricts network access to both the proxy and the servers.

Encryption keys for the traffic are determined elsewhere. The MCP requests and responses that travel through a tunnel take the key coverage of whichever Claude product sends them.